A contractor testing a retailer's support agents inside a locked-down sandbox once watched a long evaluation fail partway through because the app could not reach the model. He wants to find that kind of failure in the first minutes next time.

In Anthropic's single-agent-loop-kit, the baseline step runs a probe first: a small run of the cheapest task and the expected heaviest task. The probe proves what a full run would otherwise discover twenty tasks in. It shows that the credential works, that the network or sandbox lets the app reach the model, and that the model accepts the app's requests.

If the probe errors, the skill tells Claude to stop and sort the problem out with the person. Claude is told not to try other models or other request shapes on its own, so the contractor takes part in sorting out the failure.